# How to lay out an application on Zoom RTMS

These steps follow the Zoom plugin's `zoom-rtms` skill for Zoom Realtime Media Streams (RTMS).

**1. Start with the backend.** RTMS is primarily a backend media ingestion service. A server you run receives and processes the live audio, video, screen share, chat and transcript data. RTMS alone is not a frontend UI SDK.

**2. Pick a way to connect.** Read about the two-phase WebSocket connection architecture first. The SDK quickstart is recommended as the fastest way to receive media, and Zoom has SDK references for JavaScript and Python. Manual WebSocket gives full protocol control without the SDK. The media types reference completes the newcomer's path.

**3. Wait for the start event.** Stream handling begins only after an RTMS start webhook event reaches the backend. The opening of the skill's JavaScript quick start, shortened here, ignores other events:

```javascript
import rtms from "@zoom/rtms";

const RTMS_EVENTS = ["meeting.rtms_started", "webinar.rtms_started", "session.rtms_started"];

rtms.onWebhookEvent(({ event, payload }) => {
  if (!RTMS_EVENTS.includes(event)) return;

  const client = new rtms.Client();
  // rest of the handler omitted
});
```

**4. Add an interface if users need one.** This part is optional but common. A Zoom App SDK frontend supplies UI and controls inside the Zoom client.

**5. Link the two halves.** Stream the backend's RTMS outputs to the frontend over WebSocket. SSE, gRPC and queue workers are among the alternatives.

The resulting split gives RTMS the media and data plane, while frontend frameworks or Zoom Apps take care of presentation and user interactions.